**Chat search in Claude**

Chat search lets a user prompt Claude to look through previous conversations and reference relevant information in a new chat. It is available on the paid plans: Pro, Max, Ultra, Team and Enterprise. Giving Claude access to this additional context means the user does not need to provide the same information repeatedly, which makes it one of the ways to use a plan's usage limits more efficiently.